**Token handling in the remote and local Microsoft 365 connectors**

The remote Microsoft 365 connector for Claude Desktop on third-party inference is hosted by Anthropic, and it uses an on-behalf-of token exchange that takes place in Anthropic's infrastructure. The local Microsoft 365 connector, which is built into the desktop app, handles tokens differently: it acquires them on the user's device and stores them there.